Checking conditions at an airfield can involve reading current observations (METAR) and forecasts (TAF), working out the crosswind on a particular runway, making sense of hazards and looking at the field itself. The Claude marketplace lists a plugin that, by its own description, covers each of these: live METAR/TAF weather, runway-specific crosswind analysis, hazard decoding and live airfield webcams. Its name is Airfield Directory.